Deloitte includes human time in the cost of using a model. When it evaluates a model, it counts the time that people spend reviewing and correcting the work the model produced. Carl Bennett, CIO of Deloitte Consulting LLP, gave the reason: "If we pay less for an answer but have to run it again or spend more time fixing it, the job can still cost us more."